A recruiting platform built on the Claude API signs new business customers every week. Its onboarding script compares each one against a file downloaded from Anthropic months ago, and nobody knows whether that file is still current.

The file is Anthropic's eligibility list for zero data retention (ZDR), and it is versioned. Anthropic can add companies and remove them, and every change produces a new version with its own ID, which begins with `elst_`.

To detect a change, repeat the first API request of the list download, then compare the returned ID with the one you have stored. A different ID means there is a new version: download the new file and match against it for end customers you haven't marked yet. A mark is the eligibility record on a customer's user profile, and the marks already made stay as they are.